"Involved" has a specific meaning when you correct an MCP tunnel domain or ID in Claude Enterprise. Another tunnel, called the wrong tunnel, is involved if any one of these holds:

- The install or one of its added hosts used that tunnel's ID or tokens.
- Setup ran for that tunnel.
- That tunnel lists the install's certificate authority (CA).

When one applies, the cleanup includes comparing CA fingerprints and revoking credentials on that tunnel. Otherwise, those two steps are skipped.